**Q: What does the Python code to fetch an MCP resource look like on the client side?**

Add an async `read_resource` function to your Python client for the Model Context Protocol (MCP). A resource is data that the server exposes, and the function takes a URI parameter that identifies which one to fetch:

```python
from pydantic import AnyUrl

async def read_resource(self, uri: str) -> Any:
    result = await self.session().read_resource(AnyUrl(uri))
    resource = result.contents[0]
```

The function wraps the URI string in `AnyUrl`, awaits the session's `read_resource` call, and takes the first item of the response's `contents` list. A URI such as `docs://documents/report.pdf` would fetch a single document. The snippet stops before returning anything, and the next step is to parse `resource` according to its MIME type and return the value.